**I assumed the Filesystem extension for Claude was basically a file viewer. It can't actually change anything on disk, right?**

That's mistaken. The Filesystem extension in the Claude plugin marketplace can write as well as read. Its marketplace listing describes a set of tools that do four kinds of work: navigating directories, reading file contents, writing new files, and modifying files that already exist. So Claude can create a file or edit one in place on your local filesystem, in addition to looking at what is there. The listing says this can be useful for tasks such as file management, data processing and the automation of repetitive tasks.